A memory leak was reported in the macOS regex library when it handled files that are not valid UTF-8. Claude Code avoided it in version 2.1.314, released October 30, 2026, by switching one git command to the C locale on macOS in most, though not all, of the commands Claude runs. The command that was switched is `git grep`.